While asking for help in a public forum, a developer of a sports-league scheduling tool pasted a full terminal session. It included a still-valid Microsoft Entra token that her Azure Kubernetes Service pod exchanges for Claude API access.

The response in Workload Identity Federation is to disable the federation rule, the Anthropic record that matches the token's claims and maps them to a service account. Waiting for expiry is risky, because the longer the lifetime that the federation issuer accepts, the longer a leaked Entra token stays exchangeable.

She should also check how narrowly the rule is written. A tight match on the `oid` claim, which holds the managed identity's object ID, limits which identities can exchange a token:

```json
"claims": {
  "oid": "9f8e7d6c-1a2b-3c4d-5e6f-...",
  "tid": "<TENANT_ID>"
}
```